A research lead has to pick an AI vendor for labeling interviews in which people are hopeful and doubtful in the same breath. He asks how another team tested for that.

While building AIKKA, its voice survey tool, the community lender Pacific Community Ventures (PCV) ran the same voice transcripts through several providers and watched how each categorized, or "coded," the responses. "When we compared across providers for the level of nuance and the accuracy of the coding, Claude always won out," said Chief Data Officer Sachi Shenoy. PCV went on to run AIKKA on Claude Opus.

According to the Claude case study on PCV, the gap appeared on mixed answers. Other providers averaged a mostly upbeat answer into positive, while Claude held onto the contradictions. Shenoy illustrated this with a label like "tepid positivity mixed with uncertainty."